# Code review: adding a Claude Code marketplace to a CLI's plugin

A team maintains a command-line tool and a Claude Code plugin for it, kept at the root of its own repository. In `.claude-plugin/plugin.json`, the `name` is `deploy-helper`. A pull request adds this `.claude-plugin/marketplace.json`:

```json
{
  "name": "your-marketplace",
  "owner": { "name": "Your Name" },
  "plugins": [
    { "name": "deployer", "source": "./" }
  ]
}
```

**Location and source: approved.** For a plugin published from its own repository, the marketplace file goes beside `plugin.json`, with a single entry whose `source` is `"./"`, the repository root.

**Entry name: change requested.** The entry says `deployer` while the manifest says `deploy-helper`. The entry should carry the same `name` as `plugin.json`:

```json
{ "name": "deploy-helper", "source": "./" }
```

**Marketplace name: change requested.** `your-marketplace` is a placeholder. Choose something other authors probably won't use, since one user can't hold two marketplaces under a single name.

The pull request also adds a post-install message to the CLI:

```text
claude plugin install deploy-helper@your-marketplace
```

**Missing command: change requested.** An installer or post-install message that ships a plugin with a CLI or SDK should run or print two commands, `claude plugin marketplace add <source>` followed by `claude plugin install <name>@<marketplace>`. The marketplace gets added once, ahead of the install:

```text
claude plugin marketplace add your-org/your-marketplace
claude plugin install deploy-helper@your-marketplace
```

The source in the first line can be a GitHub `owner/repo` shorthand, a URL, or a path. Update the name after `@` once the marketplace is renamed.